Priya runs the backend for a small bookshop's ordering site, and she is tired of switching between a chat window and a database console whenever she needs to check or change something in her hosted Postgres setup. She would like to describe the task in a sentence and have it handled from the place where she is already working.

The Neon connector fits that wish. It appears in the Claude marketplace on claude.com under the tagline "Postgres, Object Storage, Managed Better Auth, and more", and it lets a user manage Neon projects directly through Claude. The controls are natural language commands, so Priya types what she wants done in plain words. To start, she opens the Neon listing, selects "Add to Claude", and connects with OAuth. The listing tells users to review and authorize every action before it executes.